Two passages from the same refused turn can be treated differently. Say `claude-sonnet-5-5` writes an introduction, uses a tool, gets the result, drafts a summary, and then refuses. The model that takes over sees the introduction, since a tool result follows it. It doesn't see the summary, which has no tool result after it, and it starts that text anew below the `fallback` block. This visibility rule belongs to Resumable Messages, in beta on the Claude API under the `resumption-2026-10-08` header.